# Troubleshooting: credentials passed from an Agent SDK application are not injected or re-signed

**Setup.** Your application starts Claude Code through the Agent SDK and passes `sandbox.credentials` entries in the `managedSettings` option. Keys in that option are parent settings, meaning settings a host supplies at launch. The machine's administrator has deployed `parentSettingsBehavior: "merge"`. That opt-in admits parent settings from any launching process, so your application qualifies just as Claude Desktop or an IDE extension does.

**Symptom 1: a file entry with `mode: mask` never yields the real value.**
This is the expected result. Claude Code forwards such an entry from a parent in sentinel-only form: it becomes a mask over the whole file, and its `injectHosts` list is emptied. With no hosts listed, the proxy never puts the real value in, whatever the platform.

**Symptom 2: your extract pattern has no effect.**
Claude Code removes all structured-masking fields from a parent's masked file entry. The removal ensures that a host's pattern can't push aside a stricter mask that another settings source has set on the same path.

**Symptom 3: an `awsPairs` pair doesn't re-sign requests.**
A pair that comes through the parent channel is never passed on in a form able to re-sign. If your pair names one of the conventional AWS variables, Claude Code puts an inert entry in its place, and that entry keeps `AWS_ACCESS_KEY_ID`, `AWS_SECRET_ACCESS_KEY`, and `AWS_SESSION_TOKEN` from being paired automatically.

**Cause.** All three symptoms come from Claude Code's stripping of parent-supplied `sandbox.credentials` entries, not from a mistake in how the entries are written.